**Repeated failed logins in the SSH log of a machine used with Claude Desktop**

A series of failed logins for one user in an SSH server's log can have a specific explanation on a machine that hosts Claude Code through Claude Desktop SSH sessions. When the machine no longer accepts that user's key while one of their tasks is still running there, the attempts continue, and each counts as a failed login. The retrying client in that situation is Claude Desktop.